Jonas, the technical founder of a tutoring startup, wants to iterate on an agent on his laptop this month and avoid hosting its loop once customers arrive. Two Anthropic products with "agent" in the name seem to compete, and he thinks he must pick one for good.

They differ in where the agent loop runs. The Claude Agent SDK (`claude-agent-sdk`) is a library that runs the loop inside your own process, on your own infrastructure. Claude Managed Agents is a hosted REST API: Anthropic runs the loop and the sandbox, and you drive it through the standard Anthropic SDK's beta surface, such as `client.beta.agents`, `client.beta.sessions` and `client.beta.sessions.events` in Python.

The two are complementary. Jonas can prototype locally with the Agent SDK and run in production on Managed Agents, building that production integration on the beta sessions and events API.